**Code execution tool billing**

The code execution tool on the Claude API gives Claude a sandbox in which to run code such as pandas. It carries a charge beyond tokens: sandbox container time is billed at an hourly rate once usage passes a free monthly allowance. For small workloads, such as an occasional query against an uploaded CSV, the amount is negligible. Teams that lean on the tool heavily should include container time in their cost accounting.